# How to replace a plugin's MCP server with a managed MCP server in Claude Desktop on 3P

In Claude Desktop on 3P (third-party), plugins can bring their own remote MCP servers, declared in `.mcp.json`. An administrator can substitute an entry from the `managedMcpServers` setting for any of them. One signal that replacement is an option is a message to the user that asks to "add the connector for your organization" or "set it up as a managed connector".

1. **Look up the plugin server.** Find its name and `url` in the plugin's `.mcp.json`. Claude Desktop uses your entry in place of the plugin server when the two have the same `url` or the same name.
2. **Create the entry.** Add it to `managedMcpServers` with a `transport` and the plugin server's `url`.
3. **Add one way to authenticate.** The entry takes one of two fields:
   - `oauth`, for a server that users sign in to.
   - `headersHelper`, for a server that takes its token from a script. Put this field on the managed entry rather than in the plugin's `.mcp.json`.
4. **Tell users what to do if you chose `oauth`.** Each user opens **Plugins**, finds your entry's name under **From your organization**, clicks **Add** next to it, and signs in.

That one sign-in covers tasks, chats, and Code sessions. An OAuth server that comes directly from a plugin works differently, because each user signs in to it once for **Code** and once for the rest of Claude Desktop.